`get_definition` is what the dictionary helper is called in a vocabulary-flashcard app's codebase, while the app's agent lists a custom tool named `lookup_word`. The developer wants the Python SDK to execute the helper whenever the agent asks. On Claude Managed Agents that is the work of the session tool runner, which runs allowed custom tool calls and sends their results. It expects each tool as an async function decorated with `@beta_async_tool`, named exactly as the custom tool is named on the agent. The helper must therefore be exposed as `lookup_word`:

```python
from anthropic import AsyncAnthropic, beta_async_tool

@beta_async_tool
async def lookup_word(word: str) -> str:  # named as on the agent
    return "a short written note"

client = AsyncAnthropic()
runner = client.beta.sessions.events.tool_runner(session.id, tools=[lookup_word], max_idle=None)
```

The function must not block, so any synchronous dictionary call goes through `asyncio.to_thread`. The latest SDK is needed, because an older runner can run a denied call.